The DCF Model Troubleshooting Guide in the dcf-model skill of anthropics/financial-services, Anthropic's GitHub repository for financial-services agents and skills, lists #VALUE! among the error values a discounted cash flow model can return. It traces this error to a wrong data type in a calculation, meaning text where a number belongs. The solution it gives is to verify that all inputs are formatted as numbers.